**Which principal gets access to a Cloud KMS key for Claude**

An administrator granting Anthropic access to a Google Cloud KMS key has to enter a principal, either in the **New principals** field of the Google Cloud console or in the `--member` flag of the gcloud CLI. An address received in an email or a chat message is never the one to enter. For customer-managed encryption keys (CMEK), exactly one Anthropic service account is correct:

```text
anthropic-cmek-client-us@gcp-anthropic-cmek-clients.iam.gserviceaccount.com
```